Prompt caching in the Claude API works well for iterative editing tasks. In such a task, the base content sent to Claude remains constant while the user refines specific aspects over several requests. Because the base content repeats, Claude's preprocessing of it can be written to the cache on the initial request and read back on the follow-ups, giving quicker responses and a lower price for the cached portion.